A shared bucket, meaning one that another workspace already sends data to, defeats the object check for Enterprise Frontier Safeguards (EFS) on Claude Models on Google Cloud (Anthropic managed). EFS is in beta, and its setup check normally relies on new objects appearing under `safeguards-data/slab/` after you send test requests to the new workspace. When the bucket already receives data from a different workspace, new objects don't show that your change took effect. Ask your Anthropic account team about the new workspace before you send it real traffic.